**Splitting cache writes by cache duration**

For a Claude Messages API request, OpenTelemetry spans break prompt cache writes down by duration, and no spans other than those for Messages API requests do so. One limit applies to streaming: the Anthropic SDK's span leaves out any tokens written to the cache from the first output token onward. Writes to the 1-hour cache are reported as `anthropic.usage.cache_creation.ephemeral_1h_input_tokens`, and writes to the 5-minute cache as `anthropic.usage.cache_creation.ephemeral_5m_input_tokens`.